Owen, newly responsible for his university department's Claude Enterprise setup, was asked to make sure uploaded skills get checked for misuse. He doesn't know where the control lives or whether his account may change it.

The control is for skill and plugin security scanning. Changing it requires being an Owner or Primary Owner, or having a custom role with **Libraries** set to **Can manage**. With one of those, Owen takes two steps:

1. Go to **Policy** in **Organization settings** (`https://claude.ai/admin-settings/skills?tab=policy`).
2. Turn **Skill and plugin security scanning** on or off. Where **Policy** is its own page, the switch is named **Plugin security scanning**.

Turning it on doesn't scan the skills and plugins the organization already has. Turning it off lets members use skills and plugins that the scan blocked. Scanning doesn't apply to organizations using CMEK (customer-managed encryption keys), zero data retention, or HIPAA configurations.